Fatima inherited a workflow file that a former colleague wrote for an early release of her team's GitHub assistant. She is upgrading it and needs to know what to do with the two lines that give Claude its task and its extra guidance.

In Claude Code Action v1.0, the GitHub action that runs Claude on pull requests and issues, the v0.x inputs `direct_prompt` and `custom_instructions` are deprecated. The replacement for `direct_prompt` is `prompt`. The replacement for `custom_instructions` is `claude_args` with `--append-system-prompt`, which appends to the default system prompt and so matches v0 behavior.

```yaml
# Old (v0.x)
direct_prompt: "Review this PR"
custom_instructions: "Focus on security"

# New (v1.0)
prompt: "Review this PR"
claude_args: |
  --append-system-prompt "Focus on security"
```

Fatima renames the first input and moves the text of the second into the quoted argument under `claude_args`.